**De-linking of thumbs up/down feedback**

De-linking is the step Anthropic applies to thumbs up/down feedback from consumer Claude products, such as Free, Pro and Max, before using it. The feedback is separated from the user ID, for example the person's email address. Anthropic also does not combine the feedback with the user's other conversations with Claude. The conversation that the feedback relates to is still stored in full, for up to 5 years, in Anthropic's secured back-end.